**Quick reference, please: keys, allowed values and defaults for `url_sources` on Claude's web fetch tool. And which tool versions take it?**

`url_sources` is optional and controls which parts of the conversation can supply fetchable URLs. Each of its three keys defaults to `{"type": "all"}`.

- `user_input` covers URLs in user messages and accepts only `"all"` or `"none"`.
- `client_tool_results` covers client-side tool results and accepts `"all"`, `"none"`, or an `"only"` or `"except"` filter that names tools.
- `server_tool_results` covers earlier web search or web fetch results, takes those same four types, and its filters name `web_search` or `web_fetch`.

The parameter works with `web_fetch_20250910`, `web_fetch_20260209`, `web_fetch_20260309`, and `web_fetch_20260318`.